The update call returned cleanly, so the developer of a furniture-assembly helper assumed that the move to a newer Claude model had worked. Then every new session on Claude Managed Agents (beta) reported a `session.error` event as soon as it called the model.

A successful update doesn't prove that the workspace is ready. If the new model has a data retention requirement that the workspace doesn't meet, the update can succeed, and the failure appears only when sessions call the model.

Three access checks come before changing `model` on the agent definition:

- The workspace can use the new model.
- Its rate limits for that model are high enough.
- It meets any data retention requirement for that model.

Giving the new model to a copy of the agent and running typical tasks on it is a further preparation step before the live agent changes.